**`A result arrived.` and `No news.`: wording for a `wait` answer**

These two strings are Anthropic's recommended `content` for answering a `wait` call in async tools on the Claude Messages API:

- `A result arrived.` fits a message that also has a late result, whether running or final.
- `No news. The wait ended after {seconds} seconds.` fits a message with no late result while a call is still running.

`{seconds}` is the number of whole seconds that the call was held, and `0` if it wasn't held. The text tells Claude how the wait ended. The API doesn't check it.